**Critical thinking demanded**

"Critical thinking demanded" is one of three specific checks in the Rigor (R) bucket of the evaluation rubrics in Anthropic's k12-teacher-skills repository. Under it, at least one task or prompt in the AI-generated classroom materials must require students to explain reasoning, evaluate a strategy or connect representations, and not just produce a correct answer.